Building inspectors upload forty annotated floor-plan images in a single message to a plan-review app, then ask follow-up questions. The developer marks only the final block of each request for reuse, and after these big uploads the earlier conversation gets processed again at full cost.

In Claude API prompt caching, a `cache_control` breakpoint looks back no more than 20 positions for an earlier cache entry, and it misses silently when the entry is farther away. There are two fixes:

- Add an intermediate breakpoint roughly every 15 positions within the long turn.
- Put the marker on a block that sits within 20 positions of the previous turn's last cached block.

A marked block looks like this:

```json
{"type": "text", "text": "Floor 3, east stairwell notes", "cache_control": {"type": "ephemeral"}}
```